Switching the `model` of the advisor tool (Claude Messages API, beta) mid-conversation changes which model the executor consults, and it may change the result format. An application that switches must handle both `advisor_result` (plaintext) and `advisor_redacted_result` (encrypted). The switch is also an edit to the request's `tools`, which needs extra care if the conversation contains thinking blocks.